An adverse event that limits instrumental activities of daily living (ADL) and needs minimal intervention is Grade 2, moderate. One that is medically significant, involves hospitalization or is disabling, and limits self-care ADL is Grade 3, severe. Below them sits Grade 1, mild (asymptomatic or mild, no intervention); above them are Grade 4, life-threatening with urgent intervention indicated, and Grade 5, death related to the event. The clinical-trial-protocol skill in Anthropic's life-sciences repository takes this five-grade scale from CTCAE v5.0 (Common Terminology Criteria for Adverse Events).